# Following one name, `get_weather`, through a tool search turn

One way to learn the Claude API's tool search tool is to track a single tool name from request to call. Tool search, supported on Claude 4.5 and later models, lets Claude discover deferred tools when it needs them. The user asks for the weather in San Francisco.

**First appearance: the request.** `get_weather` is defined in full in the `tools` array with `defer_loading: true`, next to the regex search tool.

**Absent: the opening blocks.** The assistant content begins with text announcing a search. A `server_tool_use` block follows, searching for the pattern `weather`.

**Second appearance: the search result.** The name shows up as a bare pointer:

```json
{
  "type": "tool_search_tool_result",
  "tool_use_id": "srvtoolu_01ABC123",
  "content": {
    "type": "tool_search_tool_search_result",
    "tool_references": [{ "type": "tool_reference", "tool_name": "get_weather" }]
  }
}
```

`tool_use_id` ties this block to the search call. Inside the nested `tool_search_tool_search_result` object, each `tool_reference` in the `tool_references` array carries a `tool_name`. Keep the block in the message history exactly as received.

**Between pointer and call: expansion.** The reference has no description or schema in it. The API swaps in the full definition automatically before Claude reads it, drawing on the definition you sent. Your code never performs this step, provided the `tools` parameter includes every matching definition.

**Third appearance: the call.** After another text block noting that a weather tool was found, Claude invokes it:

```json
{
  "type": "tool_use",
  "id": "toolu_01XYZ789",
  "name": "get_weather",
  "input": { "location": "San Francisco", "unit": "fahrenheit" }
}
```

The response stops there with `stop_reason: "tool_use"`, and your application runs `get_weather` and returns its `tool_result`.